Multi-group spend limit is an organization-wide Claude Enterprise setting found under Spending defaults. It settles which group cap, meaning a per-member spend limit inherited from a group, applies to a member who belongs to two groups that both carry one. The organization chooses whether the higher cap or the lower cap wins. This choice deserves deliberate attention: permissions follow a union rule in which the broader grant always wins, but for spend caps the outcome is the organization's own decision.